**Which analytics fields changed names in 2026-10-21?**

Hi all! I maintain an internal dashboard that pulls from the Claude Enterprise Analytics API. It shows usage and cost per person, keyed by email, plus an activity overview. What do I need to edit before moving off `2023-06-01`?

**Answer:** Two response fields. In the per-user usage reports and the per-user cost reports, read `actor.email_address` where you used to read `actor.email`. In activity summaries, read `data` where you used to read `summaries`.

API version `2026-10-21` stops including the old names in responses, so code that still looks up `actor.email` or `summaries` won't find them. For your dashboard, that means updating both the per-person email lookup and the activity overview.